Built-in retry is a feature of the Anthropic Python SDK that repeats failed Claude API requests with exponential backoff, meaning that the wait grows between attempts. It applies to connection errors and to these HTTP statuses: 408, 409, 429, and everything from 500 upward. The default is 2 retries. Setting `max_retries` to zero switches the feature off:

```python
import anthropic

client = anthropic.Anthropic(max_retries=0)
```